A freelance developer named Tomás has been asked to review a client's web application for weaknesses. Before he starts, he has three practical questions: where the scan will run, which projects he can point it at, and whether he needs to set up new access.

The Claude Security plugin for Claude Code, currently in beta, answers all three. Scans run inside his own Claude Code session on his own machine. They work against any repository he can clone, so the client's application qualifies as soon as he is able to clone it. And the scans use the Claude access he already has.

In practice, Tomás clones the client's repository, opens it in Claude Code with the plugin installed, and runs `/claude-security`.